A summary produced by the CEO updates action of the email-agent demo (`anthropics/claude-agent-sdk-demos`) leaves its TypeScript handler by two routes. One is the `ActionResult` that the handler returns, whose `data` object holds `summary`, `emailCount` and `weeksBack`. The other is the chat itself, where the text is posted under a bold heading. For putting generated content into the conversation, a handler of a one-click action uses the `addAssistantMessage` method of its `ActionContext`:

```typescript
context.addAssistantMessage(`📊 **CEO Weekly Updates Summary (Last ${weeksBack} weeks)**\n\n${summary}`);
```